One parsing function in a veterinary-scheduling app's admin tool handles company-wide Claude caps well, then crashes on a missing `id` when fed a single team's caps. The Rate Limits API, part of the Admin API, returns two entry shapes. An entry from `/v1/organizations/rate_limits` has `id` and `"type": "rate_limit"`. An entry from `/v1/organizations/workspaces/{workspace_id}/rate_limits` has no top-level `id`; it begins like this:

```json
{
  "workspace_id": "wrkspc_01JwQvzr7rXLA5AGx3HKfFUJ",
  "rate_limit_id": "rlt_01NwFawrTvAijwqn8AjKVBPS",
  "type": "workspace_rate_limit"
}
```

The remaining entry fields have the same names. Each kind carries `group` (which rate limit group it covers), `models` and `limits`, and each response wraps its entries in a `data` array beside `next_page`. The function can branch on `type` to read the identifying fields, then share the code that walks `group`, `models` and `limits`.